**What the listing file for an npm server contains**

Mei teaches an evening coding course. Her students have each published a TypeScript weather server for the Model Context Protocol (MCP) to npm, and they are asking what information a public listing needs.

The MCP Registry (currently in preview) takes a metadata file named `server.json`, which the `mcp-publisher` CLI publishes. For an npm-packaged server it looks like this:

```json
{
  "$schema": "https://static.modelcontextprotocol.io/schemas/2025-12-11/server.schema.json",
  "name": "io.github.my-username/weather",
  "description": "An MCP server for weather information.",
  "repository": {
    "url": "https://github.com/my-username/mcp-weather-server",
    "source": "github"
  },
  "version": "1.0.1",
  "packages": [
    {
      "registryType": "npm",
      "identifier": "@my-username/mcp-weather-server",
      "version": "1.0.1",
      "transport": {
        "type": "stdio"
      }
    }
  ]
}
```

The top level holds `$schema`, `name`, `description`, `repository`, `version` and `packages`. The package entry gives the `registryType`, the npm `identifier`, the package `version` and the `transport`. Mei reminds the class that `name` must match `mcpName` in `package.json` and that `description` is limited to 100 characters.